While building a homework-help bot, a developer hits a 400 error from the Claude API about thinking blocks. He remembers a setting called `prefix_mismatch_behavior`, adds it, and the error persists.

Two separate failures involve thinking blocks, and the wording of the message tells them apart. One error says that `thinking` or `redacted_thinking` blocks in the latest assistant message cannot be modified. It can occur when the blocks in the request don't match what the API returned. The other comes from the prefix check, and its error says that a block is bound to a different conversation.

His message says "cannot be modified", so setting `prefix_mismatch_behavior` might not clear it. He should read the position at the start of the message, such as `messages.1.content.0`, to find the offending block. With tool use, he passes back every `thinking` and `redacted_thinking` block exactly as received, including those with an empty `thinking` field.